Which endpoint rotates a secret in Claude Managed Agents (beta) depends on where the secret lives. A token on a mounted GitHub repository was first written as the array key `authorization_token` when the session was created, and PHP code replaces it by passing `authorizationToken` (camelCase this time) to `$client->beta->sessions->resources->update`. An OAuth credential for an MCP (Model Context Protocol) server lives in a vault, the credential store that a session attaches, so its new tokens go to `$client->beta->vaults->credentials->update`.